**My rule reads `labels[0]` from Inference hooks file frames. It threw an index error today even though the type was `found`. Why?**

`found` doesn't promise a label. In a file frame's `sensitivity_labels` object, that type comes with `labels`, a list of 0 to 16 Microsoft Purview sensitivity labels, and an empty list means Anthropic found none. The list has no set order either, so position zero carries no special meaning. Loop over it instead, as in this Python:

```python
info = frame["file"]["sensitivity_labels"]
if info["type"] == "found":
    ids = {l["label_id"] for l in info["labels"] if l["type"] == "mip"}
```

Remember that a label is only text in the file, and anyone able to edit the file can change or remove it. File checks are in beta for Claude Enterprise organizations.